Priya maintains a small open-source library. Before each release she opens Claude Code, Anthropic's coding agent, types the same request, and copies the answer into another tool by hand. She would like a script to do this while nobody is at the keyboard.

Claude Code has a non-interactive mode for such jobs. Adding `-p` and a prompt makes it run a single time and print the result:

```bash
claude -p "list the TODO comments in this repo" | sort
```

Because the answer is simply printed, the command suits CI hooks, pre-commit checks, and pipes into other tools. It authenticates through Priya's logged-in session or through the `ANTHROPIC_API_KEY` environment variable. If she later moves the script to CI, API-key authentication is the preferred choice. She should also know that approvals given in an interactive session don't carry over to a `-p` run.